Three tickets about the Claude for M365 add-ins, which run through the company's LLM gateway, land on Oren's desk. One team's pilot has ended and the add-in should stop for them. A training group finds the rating buttons distracting. A data team wants Claude to work without extra documents being added to chats.

Each request maps to a slug, a feature identifier in the `disabled_features` configuration key:

| Slug | Effect |
| - | - |
| `addin.access` | Kill switch: the add-in refuses to run. |
| `thumbs` | Blocks response feedback, meaning thumbs up / down and the follow-up prompt. |
| `file.upload` | Blocks attaching files to the conversation. |

A comma-separated manifest parameter would apply one list to the whole organization. Because the three groups need different lists, Oren returns `disabled_features` as a JSON array from his bootstrap endpoint, the service at `bootstrap_url` that varies configuration per user.